Seven rejections in a row show up in the logs of a prompt checker that a developer runs for an architecture studio. Only the first message mentioned a blocked project code name. The other six were harmless questions about floor plans.

The checker is the studio's AI security server for Inference hooks, the Claude Enterprise feature that sends each governed prompt to that server for an allow or deny verdict before inference runs. Every request includes the whole conversation, so the denied message travels again with each later one. A server that evaluates the whole transcript finds the code name every time and keeps denying.

The conversation can continue once the user removes the denied content from what the app sends next. That includes any file Claude would read again. The exact steps differ between claude.ai, Claude Code, Cowork and Claude Tag.